**`connector_requests().requesters().list()` (Anthropic Rust SDK, beta)**

`client.beta().organization().connector_requests().requesters().list(RequesterListParams)` lists the requesters of one connector request in an organization. The Anthropic Rust SDK implements this beta method with `GET /v1/organizations/connector_requests/{directory_connector_id}/requesters`, where `directory_connector_id` identifies the connector request. Awaiting the call returns `Page<BetaConnectorRequestRequester>`, a page in which each item is a `BetaConnectorRequestRequester`.

```rust
// params: RequesterListParams; returns Page<BetaConnectorRequestRequester>
client.beta().organization().connector_requests().requesters().list(params).await
```